A recipe marketplace runs a support agent on Claude Managed Agents through the Claude API. The agent reads orders from an MCP server that OAuth protects. The developer dislikes the current setup, which involves keeping a secret around and replacing it by hand.

Workload authorization grants remove that chore. Anthropic launched them in beta on December 8, 2026, for Claude Managed Agents on the Claude API, as part of agent identity. With a grant, an agent can call an OAuth-protected MCP server as itself, and there is no secret for you to store. The support agent therefore reaches the order server under its own identity.

The feature was not switched on automatically. To use workload authorization grants on the Claude API, the marketplace has to request access at https://claude.com/form/workload-authorization-grants.